Domain for Anything by WeInc is a Claude plugin that can point a user's domain at any https page. WeInc's examples include a Notion page, a Linktree, a Shopify store, a booking page and a Google Doc. There are limits on what it accepts: shortened links, downloads, non-https addresses and fake sign-in pages are refused as destinations.